`tool_use_input_max_bytes` and `tool_result_max_bytes` are parameters of the Compliance API's remote session messages endpoint for Claude Enterprise organizations. They cap the number of bytes returned for each tool block, and each defaults to 10,000 bytes. A value of `-1` selects the server maximum, about 1 MiB for each string. A value of `0` produces 400 Bad Request.

```bash
curl --fail-with-body -sS -G \
  "https://api.anthropic.com/v1/compliance/apps/sessions/remote/cse_01WpQrStUvXyZaBcDeFgHjK6/messages" \
  -H "x-api-key: $ANTHROPIC_COMPLIANCE_ACCESS_KEY" \
  -H "anthropic-version: 2026-10-21" \
  --data-urlencode "tool_use_input_max_bytes=-1" \
  --data-urlencode "tool_result_max_bytes=-1"
```